**Setting an auto-compact window for one model**

Claude Code can keep a compaction threshold that belongs to a single model, separate from the general `autoCompactWindow` key. Such a value is stored under `modelSettings`, and within the same settings file it outranks `autoCompactWindow` for that model. From a terminal session on Claude Code v2.1.334 or later, choosing a size in the **Auto-compact window** row of `/config` saves it for the model you are using. The command that does the same job is `/autocompact`.